# Why the Claude for Manufacturing morning report can run with nobody watching

Claude for Manufacturing is a reference-implementation plugin in the anthropics/claude-plugins-official repository. Its daily-production-report skill builds the report for a plant's morning production meeting, and the plugin's Chain 3, an overnight batch, emits it so that the page exists before the meeting begins. Several rules in the skill suit a run without a person in the loop.

The first is that the skill is read-only. It reads, computes, prices and proposes, and it writes nothing to any system of record. The skill names this as precisely the reason Chain 3 is safe to run unattended.

Repetition is handled by idempotence. If the run fires again for the same production day, it rewrites that day's report and does not create a second one.

Numbers get their own safeguard in Step 10, Emit. Claude is told to build a figures block first, in code, and then write from it. Every count, total, percentage and "N of M" is printed from a computation run in that session and listed in the block with the filter that produced it; prose and tables quote the block, and nothing is retyped from memory. The block is required on every run, attended or not, and it travels in the structured data behind the report so that each number can be checked rather than taken on trust.

The floor view, a schematic showing each machine's figures where it sits, is held back from any step that needs confirmation. An unattended run never sets up, edits or re-maps a floor layout and never draws a guess. When no layout is on file, one line says so and tells how to set one up. Its colours come from the plant profile's `OEE thresholds` line, with defaults used, and declared in the legend, until the plant confirms its own.